**Q: In my terminal, typing `/model` pops up a list to pick from. How do I switch models in a Claude Code cloud session, where I don't get that list?**

Put the value directly after the command. A cloud session doesn't bring up the terminal picker or slider, so you write the choice inline:

```
/model sonnet
```

Four commands follow this pattern in Claude Code cloud sessions: `/model`, `/effort`, `/color`, and `/rename`. Each one accepts its value as an argument in place of the picker or slider you may know from the terminal. One condition applies: whether a given argument form is available is governed by that command's own availability notes, so check those if one of the four doesn't accept your argument.